**Getting credentials into Claude apps gateway on ECS Fargate**

The config file `gateway.yaml` for Claude apps gateway, the gateway that Claude Code developers sign in to, contains no secret values, because credentials resolve at boot. In the worked AWS example on ECS Fargate they come from AWS Secrets Manager. The secret `gateway-jwt-secret` supplies `GATEWAY_JWT_SECRET`, `gateway-oidc-client-secret` supplies `OIDC_CLIENT_SECRET`, and `gateway-postgres-url` supplies `GATEWAY_POSTGRES_URL`. The mapping lives in the container's `secrets` array in the task definition, where `valueFrom` references each secret by the ARN printed when it was created:

```json
"secrets": [
  { "name": "GATEWAY_JWT_SECRET",   "valueFrom": "<gateway-jwt-secret ARN>" },
  { "name": "OIDC_CLIENT_SECRET",   "valueFrom": "<gateway-oidc-client-secret ARN>" },
  { "name": "GATEWAY_POSTGRES_URL", "valueFrom": "<gateway-postgres-url ARN>" }
]
```